`externalEditorContext` is a Boolean global config key in Claude Code, kept in `~/.claude.json`. It changes what appears when `Ctrl+G` opens the prompt you are typing in your external editor. With the value `true`, the editor buffer begins with Claude's previous response written as `#` comment lines, which lets you read that response while composing a reply. The default is `false`, and in that case the buffer holds only your prompt.